The owner of a hardware wholesaler holds a warehouse full of stock and wonders how his short-term position looks with and without it. Two ratios in the formula reference of the 3-statement-model skill, part of the model-builder agent plugin in Anthropic's anthropics/financial-services GitHub repository, give both views:

```
Current Ratio         = Total Current Assets / Total Current Liabilities
Quick Ratio           = (Total Current Assets - Inventory) / Total Current Liabilities
```

The Current Ratio divides total current assets by total current liabilities. The Quick Ratio uses the same denominator but first removes inventory from current assets; inventory is the only item that this definition subtracts. If the wholesaler has current assets of 600, of which 300 is inventory, and current liabilities of 300, the Current Ratio is 2.0 and the Quick Ratio is 1.0. The reference lists both among its credit metric formulas.